Mei-Ling, a game studio's tools programmer, has been copying a folder from the engine team's repository into her Claude Code plugin marketplace whenever it changes, so that it sits beside the plugins she writes herself.

The copying can stop, because the right plugin source depends on which repository holds the folder. For a plugin in a subdirectory of the marketplace repository itself, the entry in `marketplace.json` uses a relative path. For a subdirectory of some other repository, it uses `git-subdir`, which Claude Code fetches with a sparse checkout.

```json
"plugins": [
  { "name": "level-notes", "source": "./plugins/level-notes" },
  { "name": "shader-helper", "source": { "source": "git-subdir", "url": "https://git.example.com/engine.git", "path": "plugins/shader-helper" } }
]
```

The relative path resolves from the marketplace root, the directory that contains `.claude-plugin/`.